Dolly is a small education company focused on the UK. Its platform is built on Claude, Anthropic's AI model, which Dolly accesses through Amazon Bedrock on Amazon Web Services (AWS). The platform helps UK teachers save time in three ways: it grades assignments instantly, it generates research-backed lesson content, and it creates detailed student progress reports. Anthropic's case study on Dolly lists the company under the education industry, with AWS as its partner.